**"Claude can't work with you in this conversation" (Claude Tag)**

This notice comes from Claude Tag, the Claude app in Slack, and only the person who mentioned Claude can see it:

> Claude can't work with you in this conversation: it couldn't confirm that your Slack workspace belongs to the Claude organization this conversation uses. If your workspace should have access, ask its admin to check which Claude organization it is connected to.

It appears in channels shared across workspaces in an Enterprise Grid, where Claude checks which workspaces the sender belongs to before it acts on a request.